**Runbook: what a Java consumer does after losing its Managed Agents stream**

Use these steps when a process that was following a Managed Agents session (Java SDK, `client.beta()` namespace) has to pick the session up again.

1. **Open the stream.** Call `streamStreaming(session.id())` in a try-with-resources block. The stream buffers from this point.
2. **Read the history inside that block.** Record each past event id. While reading, look for tool calls whose evaluated permission is `ask` and that have neither a confirmation nor a result. Such a call is still paused, and you answer it exactly as the ordinary streaming loop would, by sending an allow or deny confirmation.
3. **Iterate the stream last.** Direct iteration needs Java SDK 3.3.0 or later.

```java
try (var stream = client.beta().sessions().events().streamStreaming(session.id())) {
    var seenEventIds = new HashSet<String>();
    for (var past : client.beta().sessions().events().list(session.id()).autoPager()) {
        Optional<Map<String, JsonValue>> obj = past._json().orElseThrow().asObject();
        seenEventIds.add(obj.orElseThrow().get("id").asStringOrThrow());
        // answer any ask that has no confirmation and no result
    }
    for (var event : stream) {
        Optional<Map<String, JsonValue>> obj = event._json().orElseThrow().asObject();
        if (!seenEventIds.add(obj.orElseThrow().get("id").asStringOrThrow())) continue;
        if (event.isAgentMessage()) {
            event.asAgentMessage().content().forEach(block ->
                block.text().ifPresent(textBlock -> System.out.print(textBlock.text())));
        } else if (event.isSessionStatusIdle()) {
            if (!event.asSessionStatusIdle().stopReason().isRequiresAction()) break;
        }
    }
}
```

**Output.** Agent text is printed only after an event has passed the duplicate check. The code walks the message's `content()` blocks and prints those that hold text.

**When to leave.** An idle status can mean two things. If the stop reason is `requires_action`, the session is waiting on you: remain on the stream and answer each paused call at that call's own event. This loop has no tool-call branches yet, so add them as in the normal streaming loop. Any other idle stop reason ends the loop.